Amazon Bedrock supports Anthropic's Cyber Verification Program (CVP) on one condition: the participant has a data retention exemption that covers CVP. With that exemption, an approved participant links their account, opens the Cyber Verification Program page in the Verification Portal, and turns on their tier under "Access on linked accounts." As on most products, approval by itself doesn't turn CVP access on.